**What Claude Code does with an unreadable transcript chosen in the resume picker**

A session selected from the `claude --resume` picker is loaded from its saved transcript. When reading or processing that transcript fails, Claude Code won't carry on with a half-loaded session: it stops and returns exit code 1. Versions before v2.1.216 behaved differently and left the `Resuming conversation…` spinner running with no end. Since v2.1.216, the failure is reported as `Couldn't resume the session.`, followed by a line giving the command to try again.